Financial services, manufacturing, life sciences and healthcare, technology, semiconductor, telecom and media, retail and CPG (consumer packaged goods), and mobility and public services are all sectors served by a company that joined the Claude Partner Network as a Global Premier Partner. Anthropic gave this list on October 21, 2026 when describing HCLTech, which provides solutions for each of them.